Two storage settings appear on the Claude Console's Data retention page, and the developer of a home-repair advice app wonders whether a second Google Cloud Storage bucket is needed so that colleagues can read the cases they're supposed to review.

One bucket can serve both. With Enterprise Frontier Safeguards (EFS, in beta), **Sealed Safety Data storage** chooses where Sealed Safety Data goes. **Safety Case and Transcript storage** chooses the bucket for Transcripts and Safety Cases. Those aren't sealed, so your team can read them. When the page shows the second setting, you can select the same bucket in both.

On Claude Models on Google Cloud (Anthropic managed), the second setting is required: the save fails if no bucket is selected there. If the page on that platform doesn't show the setting, contact your Anthropic account team before saving.